**Briefing: Pyvar Liquidity Risk in the Claude marketplace**

Pyvar Liquidity Risk is a plugin listed in the Claude marketplace, at claude.com/marketplace/plugins/pyvar-liquidity-risk. Its tagline reads "40 functions: LCR, NSFR, HQLA, cash flow, ILAAP, intraday, LiqVaR". The listing page carries an "Add to Claude" link.

**What the plugin contains.** One item appears under "What's included": a skill named `pyvar-liquidity-risk`. The skill runs pyvar's 40 liquidity-risk functions, and it runs them on the live pyvar.com API.

**The abbreviations.** In standard banking usage, LCR is the liquidity coverage ratio and NSFR is the net stable funding ratio. HQLA stands for high-quality liquid assets, and ILAAP stands for internal liquidity adequacy assessment process. LiqVaR is the last item in the tagline, where it appears only in that short form.

**What the skill runs.** According to the marketplace listing, the functions run by `pyvar-liquidity-risk` include the following:

- LCR and NSFR
- HQLA classification
- cash-flow ladders
- stress scenarios
- survival horizon
- intraday liquidity
- funding concentration

These entries name areas of liquidity-risk work, and they should not be read as a function-by-function inventory of all 40. The displayed description of the skill breaks off with an ellipsis just after funding concentration, so the list is partial.